Paula, a desktop technician at a state auditor's office, has her agency's bootstrap address, the value that points Claude Desktop at Claude for Government. She has a fresh install on one test machine and can't find a field for the address.

The field is in Claude Desktop's Configure Third-Party Inference window, which is reached through Developer Mode. Her test account needs a seat tier, the device must reach Claude for Government, and she needs administrator rights. Then she proceeds in this order:

1. Open Claude Desktop without signing in.
2. Turn on Developer Mode from the Help menu.
3. From the Developer menu, open Configure Third-Party Inference.
4. Select Source and enter the bootstrap address.
5. Leave the other settings as they are, and apply the changes.

The app restarts, and she chooses Sign in with your organization. The agency's settings arrive at sign-in.